Receiving Access Transparency events on Claude Platform takes no new endpoint and no new credentials. The `anthropic_access` activities, each recording an Anthropic employee's view of covered content, land in the Compliance API Activity Feed that the organization already has and are read under its existing Compliance Access Key. Audit, export and SIEM integrations built for the Compliance API continue to apply. An organization whose Compliance API is off must turn it on and create a key before it can receive the events.